# Code review: adding enforcement hooks to a Claude Code project

The pull request adds hooks to the repo's `.claude/settings.json`. Hooks are actions that Claude Code runs at fixed points, such as before a tool call (`PreToolUse`) or after one (`PostToolUse`). The formatter hook is shown in full:

```json
{
  "hooks": {
    "PostToolUse": [
      {
        "matcher": "Edit|Write",
        "hooks": [
          { "type": "command", "command": "f=$(jq -r '.tool_input.file_path') && npx prettier --write --ignore-unknown \"$f\"" }
        ]
      }
    ]
  }
}
```

**Formatter hook: approved.** Claude Code will run Prettier on the file after every `Edit` or `Write` call. The PR description claims that all edits get formatted, which overstates it. Only the tools listed in `matcher` trigger a hook, so a file that Claude changes through the `Bash` tool is left as it is. Please correct the description.

**Migrations guard: changes requested.** You wrote it as a `prompt` hook. A `prompt` or `agent` hook asks another model for the decision, so it isn't deterministic, and enforcement needs the type `command`, `http` or `mcp_tool`. Replace it with a `PreToolUse` hook that exits with code 2 for paths under `migrations/`. You can ask Claude to `write a hook that blocks edits to the migrations folder` and then check the result in `/hooks`. Add an `Edit(./migrations/**)` deny rule as well, which blocks edits by some shell commands too.

**Secret scan before commits: changes requested.** This `PreToolUse` hook has no setting for its own failure. Add `onFailure: "block"` to it so that a crash or timeout also stops the action. While the scanner is down, we want the commit blocked instead of passing through unscanned.